**Q: I've written actions for the email-agent demo, so I'm returning `success` and `message` from my listener too. Same result shape, yes?**

No, `success` and `message` belong to `ActionResult`. A listener, the event-triggered kind of script in the email-agent demo (anthropics/claude-agent-sdk-demos), returns a `ListenerResult`. In the UI State and Components Specification, that TypeScript interface requires `executed: boolean` and `reason: string`. It also has an optional `actions?: string[]` field that lists the email actions taken.

```typescript
return {
  executed: true,
  reason: `Tracked ${classification.type} of $${classification.amount} in ${classification.category}`,
  actions: [`labeled:Finance`]
};
```

Here `classification` holds financial details extracted from the email. When the listener skips an email, it can return just `executed: false` with a `reason` and omit `actions`.